**Seeing what a VS Code session costs without plan limits**

On Vertex, Bedrock or Foundry, or with an API key, plan limits do not apply to Claude Code. For those users of the VS Code extension, version 2.1.277 (September 18, 2026) added a session's cost and its token usage to the interface. The figures appeared in two places: the session manager and the Account & usage dialog.